Vector databases change faster than the four engineers behind a legal-research search tool can read about them. They have a chat channel for interesting links, which mostly fills up and goes unread.

A ready starting point exists among the Claude Managed Agents quickstarts: Field monitor. It scans software blogs for a given topic and writes a weekly what-changed brief, which suits a team trying to keep up with a fast-moving technical field. Given "vector databases" as the topic, it searches recent posts, groups them by theme and writes a dated digest page to Notion.

The quickstart's console key is `field-monitor`, and the same string appears in the metadata of its agent definition:

```yaml
metadata:
  template: field-monitor
```

The display name is written differently, as `Field monitor`, with a capital letter and a space.